Claude in Chrome was changed in Claude Code 2.1.251 so that browser actions always go through Claude Code's permission checks. The rule includes sessions with telemetry disabled. Those sessions had previously relied on the Chrome extension's own prompts, and from this version on they use Claude Code's checks like any other session.